The Claude Code ROI guide in Anthropic's claude-code-monitoring-guide repository says that actual Claude Code usage patterns depend on four factors. Workflow complexity ranges from simple bug fixes to architectural reviews. Developer preferences differ, since some use "ultrathink" for complex analysis and others prefer iterative conversations. Project phase may be initial development, maintenance or refactoring. Team collaboration may mean individual work or pair programming with Claude. The guide advises using telemetry data as input for the organization's own value assessment framework.